A retired postal worker who walked the same route for thirty years wants to show her grandson the town where she grew up, inside the block-building game he plays every afternoon. Rebuilding it by hand, street by street, would take her far too long.

Real City Map Design for Minecraft, a plugin on the Claude marketplace made by Pagespool, is aimed at this wish. According to Pagespool's listing, the user names a town and gets a Minecraft world with that town's real streets, houses and hills. The listing offers an "Add to Claude" button for getting the plugin.

She should know who stands behind it. The listing says plainly that the plugin is "Not an official Minecraft product" and is "Not approved by or associated with Mojang or Microsoft." It is Pagespool's work, not the game makers'.